# Harness Review: Mid-Conversation Changes and the Claude API Prompt Cache

These comments cover an agent harness that uses prompt caching, where a stable request prefix is billed at the cache-read rate.

**The harness rewrites `system` to add instructions.** Send a `role: "system"` message inside `messages` instead, and use a turn-scoped reminder (`clear_at`) for text that should not persist. These append-only forms keep the prefix. Availability varies by model, so confirm support.

**It rebuilds `tools` when a capability unlocks.** `tool_addition` and `tool_removal` blocks make the change without editing `tools`, again where the model supports them.

**It states the model's default `effort` explicitly.** Approved. That is equivalent to leaving the field out, so the cache is unaffected.

**It raises top-level `effort` for hard steps.** Treat this, like a `thinking` change, as starting the cache over. Per-message effort preserves the cache only if the model and the `thinking` setting being sent both accept it; any other combination returns a 400. Top-level `effort` does sit outside the preserved-thinking check, which ties thinking blocks to their conversation on models that run it, as do `max_tokens`, `tool_choice` and `cache_control` markers. Passing that check does not save the cache here.

**It changes other settings mid-task.** Toggling `speed`, adjusting the task budget, setting or changing a structured-output format and running context editing each break the cache. So do the dynamic text above the breakpoint and the model swap, because each model keeps its own cache. A thinking block that the API drops alters the messages cache from that position forward.

**Requested change.** Move the model swap and top-level effort change to a point where the cache breaks anyway: between conversations, or on the first request after a compaction. The request that triggers the compaction is the wrong place.